**Advanced options**, inside the Configure key step of the AWS KMS Create key wizard, holds two of the four settings that a key for customer-managed encryption keys (CMEK) on Claude Platform on AWS requires. Set **Key material origin** to KMS and **Regionality** to Single-Region key there. The other two settings sit in the main part of the same step: **Key type** must be Symmetric, and **Key usage** must be Encrypt and decrypt. Click **Next** once all four are selected.